A retailer that runs its product-search assistant on Claude keeps its storage in Google Cloud. A developer writes a job to watch for investigation requests from Anthropic, points it at `review-cases/` in the bucket root, and never gets a result.

The job is missing the first folder of the path. With Enterprise Frontier Safeguards (beta), the Case bucket holds Safety Cases (requests to investigate messages) and Safety Notices (messages from Anthropic). In a Google Cloud Storage bucket set up with the Terraform file from the Claude Console, each path starts with a folder named after your Anthropic organization ID.

For alerts, list these two locations on a schedule with the Cloud Storage JSON API's `Objects: list` method:

- `<organization ID>/review-cases/`
- `<organization ID>/review-notices/`

Alert on each new object so that the team can respond promptly.